**The Autodesk Fusion connector for Claude**

The Autodesk Fusion connector links Claude to Autodesk Fusion so that users can create and modify 3D models in conversation. It comes with a condition: a Fusion subscription is required. Anthropic's Claude changelog announced it among the new connectors for creative tools, alongside others such as Blender, SketchUp, and Adobe for creativity, each of which does something that depends on its own tool.